**Getting a plugin release to Claude Code users**

Pushing new code to a plugin is not, on its own, what makes Claude Code hand users a fresh copy. Claude Code compares the version it computes for the plugin with the version on the user's machine and replaces the copy only if the two differ. The first place it looks for that value is the plugin's `plugin.json`, and the fallback is the entry in the marketplace catalog, `marketplace.json`. To ship a release, the maintainer therefore changes the `version` field. In-place loads from a local-path marketplace work differently and always use the current files.